A `request_uri` for the browser redirect comes from a server-side step in Claude Platform OAuth, which is in beta: your back end first sends the authorization parameters directly to `auth.claude.com`, and the value comes back in return. This step is called a pushed authorization request, or PAR (RFC 9126), and Linked billing integrations must use it. Once a `request_uri` expires or has been used, start over with a new pushed request.